An independent biostatistician has a Synapse.org login and uses Claude for analysis planning. Until now he has copied project descriptions out of Synapse and pasted them into the chat by hand, and he wants Claude to look things up directly.

He can do that with the Synapse.org connector, which an individual Claude user sets up in three steps. First, he opens Synapse.org in the connectors directory. Next, he connects it to Claude. Last, he follows the instructions to authenticate with his Synapse.org account. After that, Claude can search Synapse and retrieve data and metadata for him, within the access controls of each project. Data that are not public require approval from Synapse's governance team before he can access them.